**CA certificate requirements and the replacement root**

The CA certificate requirements of a Claude Enterprise MCP tunnel apply in full to the new certificate authority (CA) you make when replacing the CA behind a server certificate you supplied. Meeting some of them is not enough; the new CA has to meet all of them. It must also be a self-signed root CA, and you create it in your own certificate system.